**What can be tuned on a single MCP tool?**

For one tool from a Model Context Protocol (MCP) server, a Claude Managed Agents (beta) agent definition can say which tool is meant, whether it is switched on, and which permission policy governs it. Web settings of the kind `web_search` and `web_fetch` have are not among the options, and neither is the `type` field seen on built-in toolset entries. The three available fields are `name`, `enabled` and `permission_policy`, written in the `configs` array of the `mcp_toolset`.